**Glossary: kept turns**

*Kept turns*, in Claude API compaction (beta header `compact-2026-09-04`), are whatever turns come after the compaction block. Some are recent turns that you chose to leave out of the compaction request. Others arrived while the API was writing the summary during background compaction. The validity of their thinking matters only if your application sends thinking blocks back to a model with preserved thinking, such as `claude-opus-5-6`, and keeps turns after the block or after your own summary or cut.